**Does Claude Code's `/claude-api` skill still tell Mac users to run `xattr` when installing `ant`? And does its Datadog tracing setup match the Console's?**

Both points were addressed in Claude Code 2.1.314 (October 30, 2026), which updated the `/claude-api` skill. The `xattr` step for macOS was outdated, and the skill's `ant` install instructions dropped it. On the Datadog side, the skill's setup for API tracing was changed to send this header, which the Console also sends:

```
dd-llmobs-enabled: true
```